On a school administrator's list are a dozen things she does with Claude: attendance recaps, newsletter drafts, occasional brainstorming about events. Some feel routine enough to run on their own, while others seem to need back-and-forth. She wants a fast way to sort them.

A method for this sorting is on the agenda of "Scheduled tasks: hand Claude the work you repeat every week," a live webinar from Anthropic and its partner Andela that was scheduled for Dec 22, 2026. Under the heading "What's worth scheduling," the session offers four quick questions. Their purpose is to tell a user which work to hand off to a scheduled task, meaning recurring work Claude runs on a schedule, and which work to keep in a chat with Claude. The administrator could put each item on her list through those four questions before automating anything.